**Keeping sessions and sub-agents on one Bedrock prefix**

To have every session and sub-agent run on Amazon Bedrock inference profiles with a single prefix, `eu.` for example, an administrator of Claude Desktop on 3P, the third-party inference deployment, lists only IDs that begin with that prefix. A sub-agent is then left with two choices: the model its session already runs on, or one of the listed IDs. The list goes in the `inferenceModels` key.